`write_file` is an example of a Claude API tool that uses eager input streaming, the option that streams tool input without buffering. The `eager_input_streaming` flag sits at the top level of the definition, outside `input_schema`. The tool takes a `path` and the full file `contents`, and both are required.

```json
{
  "name": "write_file",
  "description": "Write text to a file",
  "eager_input_streaming": true,
  "input_schema": {
    "type": "object",
    "properties": {
      "path": {"type": "string"},
      "contents": {"type": "string", "description": "Full file contents"}
    },
    "required": ["path", "contents"]
  }
}
```